**Design note: support paths for a university's Claude for Education rollout**

*Context.* Claude for Education is Anthropic's university offering. Admins, Owners, and Primary Owners set up and manage the account, and students, faculty, and other users work in it. Support is organized differently for these groups, so a rollout plan has to say where each kind of question goes.

*Direct support.* Anthropic Support works directly with Primary Owners and Owners. The Help Center article "How to get support" describes their support options.

*Individual users.* A student or faculty member with a question follows one of two routes:

1. Self-service in the Claude Help Center (support.claude.com).
2. Escalation through the university's own support channels.

*Consequence for the design.* The second route relies on something the university provides. Anthropic recommends that a documented support channel for user escalations be in place prior to going live. In a rollout schedule, documenting the channel comes ahead of the launch date, so that users have somewhere to escalate from the first day.

*Onboarding material.* Anthropic also suggests that administrators distribute the Help Center article "FAQs on using Claude for Education at your university," which helps students, faculty, and other users get started successfully.

*Resulting plan.* The administrators document the escalation channel, share the FAQ article, and tell users about both the Help Center and the university channel. Primary Owners and Owners serve as the people who receive assistance from Anthropic Support directly.